Ibrahim is preparing a trade show booth for a solar equipment supplier. He made a short animated product comparison with Claude, and the booth's display needs a video file. His plan is to play the animation on his laptop and capture it with screen recording software, then trim the ends.

That workaround isn't needed. The animation was created with Claude Motion, in beta on Team and Enterprise plans, which has a download built in. To get the file, Ibrahim clicks "Export" and chooses MP4. If he has closed the animation, he can find it in the **Artifacts** tab, where every animation he creates is saved.

Export is the option for downloading. When he wants to share the animation itself, which starts out private to him, he opens it and clicks "Share."